A research team lead already has a company's annual filing on hand and would like to build the spreadsheet before anyone writes up the business. He wonders if that order breaks anything. In the initiating-coverage skill from Anthropic's financial-services repository, it does not: Task 1 (Company Research) and Task 2 (Financial Modeling) are independent and can be run in either order.

The later tasks have strict dependencies. In the skill's execution order, Task 3 (Valuation Analysis) requires Task 2's output, Task 4 (Chart Generation) is listed as requiring the outputs of Tasks 2 and 3, and Task 5 (Report Assembly) requires all previous outputs. The skill's task selection table lists more for Task 4: Tasks 1, 2 and 3 plus external data. Tasks 3-5 must verify their inputs before proceeding, so he can start with Task 2 but cannot jump ahead to Task 3.